**Q: What do administrators and security people actually get to control or review in Claude for Government?**

Anthropic describes the governance controls in Claude for Government, its platform for federal and state agencies, as purpose-built for public sector agencies. The controls serve two audiences. Administrators can set configuration defaults, and they can allocate and control spending across departments. Security teams and authorizing officials get audit logs, along with documentation that supports the agency ATO (authorization to operate) process. In practice the administrator side is about how Claude is configured and how money is divided among departments, while the security side is about records and documents for review.